A strategy analyst notices that his company's AI research helper improvises a new method for every question. He would like it to follow established ways of reviewing literature and spotting patterns, and to keep the company's priorities in view.

In the illustrative single-agent research example in Anthropic's guide "Building Effective AI Agents," the agent handles this through Skills, modular packages of specialized knowledge and workflows. It uses three kinds. Research methodology skills guide systematic literature review approaches. Data correlation skills supply frameworks for identifying meaningful patterns. Business intelligence skills keep insights aligned with organizational priorities.

The guide's reasoning is that these Skills let the agent apply proven frameworks instead of reasoning from first principles, which it says improves both accuracy and efficiency.